**Worked example: two follow-ups after a protocol draft**

A clinical development team has a Phase 2 protocol that Claude drafted with the Clinical Trial Protocol skill. Two questions remain open.

**Are the eligibility criteria stricter than those of comparable studies?** Eligibility criteria decide who can join a trial. The team has the Clinical Trials connector added, which searches ClinicalTrials.gov, and Claude can read every trial's criteria there in full. The team sends:

```text
Compare our eligibility criteria with those of the similar trials you found. Show where ours are stricter, and cite each trial's NCT number.
```

An NCT number identifies a trial on ClinicalTrials.gov, so the citations let the team look up each comparison.

**What happens if the drug's effect is smaller than planned?** The team's assumed effect size came from a small Phase 1 cohort, and an effect size from such a cohort may be an overestimate. Power is the chance that the trial detects an effect of a given size. The team asks:

```text
How does our power change if the effect is smaller than we assumed?
```

An answer could look like the following, with figures that are for illustration only:

| Effect (points) | Power |
|---|---|
| 3.0 | 90% |
| 2.5 | 77% |
| 2.0 | 58% |

The team passes this analysis to its biostatistician, who should confirm the sample size. The draft also goes out for clinical, regulatory and legal review, because it is not medical, legal or regulatory advice.